A continue request shows only two cache markers in its body, one at the top level and one on a message block, and the Claude Messages API still rejects it. The rest were set earlier: if the request that created the message thread (beta, header `message-threads-2026-08-12`) put three `cache_control` breakpoints on `system` and `tools`, those count again now, which makes five against a limit of 4. Freeing a slot on this thread is impossible, since sent breakpoints can be neither removed nor relocated. The 400 for exceeding the limit has the code `thread_unsupported_request`.